A supervising attorney has one worry about letting her students work with AI: that a machine-written answer could reach a tenant or a court before she has seen it.

Claude for Law School Clinics, a plugin in Anthropic's anthropics/claude-for-legal repository, addresses this by dividing the work three ways. The plugin scaffolds it, a student reasons through it, and a supervising attorney reviews it. Its README states that every output is a draft for student analysis and attorney review, "marked, gated, and logged." The baseline mark on each output is this label, a review label that gets stripped before anything goes out:

`[AI-ASSISTED DRAFT — requires student analysis and attorney review]`

According to the README, nothing leaves the clinic without going through the supervision model that the professor set at setup. She chooses her supervision style when she runs `/cold-start-interview`.